**Finding which model answered a turn**

Attributing a reply to a model is possible in a Claude Enterprise local session transcript only for assistant turns captured from the Claude API. User messages have no model to report. Neither do assistant messages with a non-null `provenance` (the capture-exception field): no model produced endpoint-generated markers or history asserted by the client, and for unavailable content the serving model isn't known. All of those cases yield `null`. The value to read is the `model` field that the Compliance API local session messages endpoint puts on every message.